The Infor Industry AI for Claude plugin, according to its listing in the Claude marketplace, operates on live data from Infor M3. The same listing says that every change sits "behind an explicit yes." That description applies across the buyer, production planner and customer service rep work that the plugin handles in M3.